**Q: I forgot to give my Claude Managed Agents session its memory store. I assume I can just attach it now that the session exists?**

No. A memory store can be attached to a session at creation time only, so it has to be in the body of the `POST /v1/sessions` call. For a session that was created without it, the way forward is a new session with the store listed in `resources`:

```json
"resources":[{"type":"memory_store","memory_store_id":"memstore_...","access":"read_write","instructions":"..."}]
```

`memory_store_id` identifies the store, and the entry also carries `access` and `instructions`. With `read_write`, the default, the agent can update the store across runs; `read_only` suits reference material that the agent shouldn't modify.